**We just launched and I honestly don't know how secure or compliant our code is. Is there a recommended first move with Claude?**

Anthropic's Founder's Playbook, in its Launch stage chapter, says to begin by assessing your current status. It advises having Claude Code scan your codebase against the specific compliance frameworks and standards that your target market requires, and it gives SOC 2, GDPR and HIPAA as examples of such frameworks. Which ones you scan against depends on the market you are selling into. According to the playbook, the scan surfaces two kinds of findings, vulnerabilities and compliance gaps. It presents this assessment as the first step in making security and compliance a product workstream.